**I'm new to this and have my skill ZIP ready. Where do I click to add it to Claude?**

In claude.ai, open claude.ai/customize/skills/yours. In the Claude desktop app, pick **Customize** in the sidebar and then **Skills**, or pick **Plugins** if the sidebar shows that instead. Select **Add**, then **Upload skill**; if that entry isn't in the menu, choose **Upload plugin**. Drop in the file or browse for it, and select **Upload** if the page shows that button. On the **Plugins** page, **Upload skill** begins uploading the moment the file is added. The skill then appears among your skills. Team and Enterprise plans need skills turned on and settings that allow uploads.